Months ago, a financial analyst wrote careful instructions and tight limits for the AI agent that helps her team. The underlying model has since changed, and she wonders whether her setup still fits.

Anthropic's article "Building effective human-agent teams" advises retesting tasks as models change and improve. Prompts may need re-wording, and guardrails that used to be helpful may constrain a smarter model from pursuing more creative solutions. The article treats learning an agent's abilities like getting to know a new human colleague. Users have to experiment with giving the agent many different tasks, which teaches them what it is capable of, how to describe the goal clearly, what skill files it needs, and which prompts best elicit the desired behavior. The analyst can rerun her earlier tasks, then revisit both the wording of her prompts and each guardrail.